**`bundle_id` and `credential_id` in Get Bundle Credential**

`bundle_id` and `credential_id` are the two path parameters of Get Bundle Credential, the beta Claude API endpoint that retrieves one credential of a Claude Tag Bundle. Both are strings. `bundle_id` is the Bundle's identifier and starts with `capp_`. `credential_id` is the credential's identifier and starts with `apc_`. They fill these positions in the URL:

```
GET /v1/organizations/claude_tag/bundles/{bundle_id}/credentials/{credential_id}
```